**Protected resource metadata (RFC 9728) in Claude's OAuth discovery**

Protected resource metadata is the JSON document, defined in RFC 9728, that Claude reads to locate the authorization server for a remote MCP server. The document names the authorization server, and that server can run on a different host from the MCP server itself. A developer whose connector uses OAuth serves this document so that Claude knows where sign-in takes place. The same lookup applies in claude.ai, Claude Desktop, Claude mobile, Claude Code and Cowork.